**Reading the state of External Storage in Terraform**

To see what state an Anthropic External Storage bucket is in, look at four blocks: `active`, `available`, `draining` and `pending_configuration`. You cannot set any of them in configuration, because they are read-only. External Storage is a bucket in your organization's own cloud account that receives inference data from each attached workspace. The four blocks are nested under the `status` attribute of the `anthropic_beta_external_storage` resource in the Anthropic Terraform provider.